# Troubleshooting rows in Claude Code agent view

Agent view (`claude agents`, research preview) shows each Claude Code background session as a row. The symptoms below come from older releases, and each entry names the release that changed the behavior.

**A new session stops with `Session <id> was stopped while the respawn was in flight`.**
Before v2.1.246, pressing `Enter` on the row of a session you had just dispatched could stop it this way if its worker process was still starting. Version 2.1.246 made Claude Code wait for the process and then attach.

**One named session shows up twice in JSON output.**

```bash
claude agents --json
```

After you backgrounded a named session, releases before v2.1.246 could report the terminal where you pressed `←` as a second session carrying the same name. From v2.1.246, the session was listed once.

**Two rows have exactly the same name.**
Backgrounding a named conversation again used to add another row under the identical name. Version 2.1.246 allowed the new row to be numbered, as in `my-session (2)`, while the existing row kept its name.

**A GitLab merge request is labeled `#1234`.**
That was the label before v2.1.233. For a session linked to a GitLab merge request, v2.1.233 switched the row label to GitLab's own reference syntax, `!1234`.

**Pasting a merge request URL doesn't find its session.**
Earlier releases matched a pasted GitLab merge request URL to a session only when that session's first prompt contained the URL. Version 2.1.233 made pasting the URL into the dispatch input, where you type new tasks, select the session linked to that merge request.